**Is the parser dropping notes? A used-car appraiser's bug hunt**

After a release, a used-car marketplace's appraisal agent on Claude Fable 5.2 shows dealers far fewer lines such as "comparing recent auction prices." The developer suspects the streaming parser and starts adding logs.

Two other things deserve a look first. These lines are progress updates (beta on the Claude API), short notes written before tool calls, and Claude Fable 5.2 produces fewer when either of these holds:

- The request uses a higher effort level.
- The task runs a long chain of tool calls.

If the release changed either, thinner output is expected. A different symptom, blocks that arrive with no text, points to `display`: the default `"omitted"` leaves them empty, while `"updates"` with the `thinking-display-updates-2026-08-18` beta returns text, though an occasional block can be empty under any value. To get more notes, ask in the system prompt or send a turn-scoped system message.